For a Python process that serves self-hosted Claude Managed Agents sessions (beta), responds to `SIGINT` and `SIGTERM`, leaves at least 10 seconds between memory syncs, and logs store deletions without performing them, authenticate `AsyncAnthropic` with the environment key as `auth_token`. The working directory `/workspace` has to exist already. Inside an async function, hand the client to `EnvironmentWorker` from `anthropic.lib.environments`:

```python
async with AsyncAnthropic(auth_token=environment_key) as client:
    worker = EnvironmentWorker(
        client,
        environment_id=environment_id,
        environment_key=environment_key,
        workdir="/workspace",
        memory_sync_interval=10,
        memory_sync_deletions="log_only",
    )
    task = asyncio.create_task(worker.run())
    loop = asyncio.get_running_loop()
    for signum in (signal.SIGINT, signal.SIGTERM):
        loop.add_signal_handler(signum, task.cancel)
    with contextlib.suppress(asyncio.CancelledError):
        await task
```